Rafael's retail analytics team reaches Claude through Claude Platform on AWS. A teammate handed him an upload script that points at `api.anthropic.com`, and he needs the version that fits their setup so he can publish the team's forecasting instructions.

On Claude Platform on AWS, the Create Skill call (beta) goes to a regional host, `https://aws-external-anthropic.$AWS_REGION.api.aws/v1/skills`, as multipart form-data. It authenticates with the AWS API key as a bearer token and names the workspace in the `anthropic-workspace-id` header:

```bash
curl https://aws-external-anthropic.$AWS_REGION.api.aws/v1/skills \
    -H 'Content-Type: multipart/form-data' \
    -H 'anthropic-version: 2026-10-21' \
    -H "Authorization: Bearer $ANTHROPIC_AWS_API_KEY" \
    -H "anthropic-workspace-id: $ANTHROPIC_AWS_WORKSPACE_ID" \
    -F 'files[]=@/path/to/file'
```

Rafael sets `AWS_REGION`, `ANTHROPIC_AWS_API_KEY` and `ANTHROPIC_AWS_WORKSPACE_ID`, then points `files[]` at his files, which share one top-level directory with `SKILL.md` at its root.